Routing Anthropic's requests, warnings, and questions in Enterprise Frontier Safeguards (beta) can rely on a few JSON fields. Read `kind.type` for `response_requested`, `warning`, or `question`. Look at `case_ids` for the Safety Cases involved, treating an empty list as the entire organization. The `message` text holds at most 2,000 characters and quotes no Transcript (a copy of a prompt and response). The remaining fields are `schema_version`, `created_at`, `respond_by`, and the `rvn_`-prefixed `id` used as the filename. Together they make up a Safety Notice file.